**Using a test suite to decide where high effort is spent**

When tests or a verifier can tell passing Claude outputs from failing ones, not every task has to be run at `high` effort. Anthropic measured an alternative internally: it matched the pass rate of an all-`high` run while costing roughly 40% less, though the figure is directional and worth measuring on your own workload. The method is re-running failures: start each task at `low` effort and send only those that fail the check back at `high`.